Running Claude through a cloud platform changes one early step and leaves another alone for a company whose customers apply to Anthropic for zero data retention (ZDR). What stays the same is that an organization on the Claude API creates each customer's user profile and the enrollment link used to apply. What changes is the order: since access may have to be set up first, the company contacts its account team ahead of accepting the Platform Zero Data Retention terms.